Making a saved agent available for session threads in Claude Managed Agents does not make it available to workflow runs, and the reverse holds as well. The reason is that the beta Agents API keeps one list for each purpose and does not add an entry from one to the other. Agents that can be spawned as threads go in `subagents.predefined_agents`, and agents that a run's plan can use go in `workflows.predefined_agents`.